**Q: I want to practice using AI on real business data from start to finish. What file should I use, and what's the sequence?**

Choose a real document that you've already looked at and have some familiarity with, such as a sales report, customer feedback summary or inventory list. Claude Academy's AI Fluency for Small Businesses course suggests this for practicing one complete Delegation-Diligence loop, in which you decide upfront what to hand to AI and then take responsibility for the result.

The sequence has three stages. First you pick the piece of real business data. Next you prepare it safely for AI by stripping identifying details from a copy. Finally you evaluate and own what comes back, verifying it against what you already know about the document.